Step 8 of the funding-digest skill, in the partner-built S&P Global plugin (anthropics/financial-services), is a four-part QA pass on the deal flow slide. Content QA verifies text, numbers, company names, valuation figures and deal links. Visual QA renders the slide to an image and looks for overlaps, text overflow, misalignment, low contrast and logo sizing problems. Link QA confirms that the Capital IQ URLs carry the right transaction IDs. At least one fix-and-verify cycle must happen before the slide is declared done.

```bash
python -m markitdown deal-flow-digest.pptx
python /mnt/skills/public/pptx/scripts/office/soffice.py --headless --convert-to pdf deal-flow-digest.pptx
pdftoppm -jpeg -r 200 deal-flow-digest.pdf slide
```